An ecologist needs an agent to analyze three bird-count exports stored in S3, each about 90 MB, and asks a developer to hand over just those files. Claude Managed Agents on Amazon Bedrock copies a single file into the session's sandbox through an `s3_object` entry in `resources` of the beta Create Session request (`POST /anthropic/v1/sessions`). The entry takes `type`, `mount_path`, `region` and `s3_uri`, plus optional `description` and `instructions`. One object can be up to 100 MB, and all objects in a session up to 250 MB together, with 1 MB meaning 1,000,000 bytes. Each export fits alone, but three total 270 MB, so only two can be copied this way in one session. The account needs S3 folders and files turned on, and the agent needs the `read` tool.

```json
{
  "type": "s3_object",
  "mount_path": "/mnt/workspace/counts-spring.csv",
  "region": "us-east-1",
  "s3_uri": "s3://bird-survey/exports/counts-spring.csv"
}
```